**Reference card: where the answer lands in the Anthropic TypeScript SDK**

Three call styles of the Anthropic TypeScript SDK end in a complete message from Claude. All snippets use `const client = new Anthropic();`.

**Single request.** Await `client.messages.create`, then walk the content blocks and keep those of type `"text"`. The `usage` property reports exactly how many tokens the request used.

```typescript
const message = await client.messages.create({
  max_tokens: 1024,
  messages: [{ role: "user", content: "Hello, Claude" }],
  model: "claude-opus-5-6"
});
for (const block of message.content) {
  if (block.type === "text") console.log(block.text);
}
console.log(message.usage); // for example { input_tokens: 25, output_tokens: 13 }
```

**Streaming helper.** A `"text"` handler sees text while it arrives, and `finalMessage()` resolves to the accumulated whole.

```typescript
const stream = client.messages
  .stream({
    model: "claude-opus-5-6",
    max_tokens: 1024,
    messages: [{ role: "user", content: "Say hello there!" }]
  })
  .on("text", (text) => console.log(text));
const whole = await stream.finalMessage();
```

**Tool runner (beta).** Define a tool, meaning a function the model can call, with `betaZodTool`, list it in `tools`, and read `content` on the awaited result.

```typescript
import { betaZodTool } from "@anthropic-ai/sdk/helpers/beta/zod";
import { z } from "zod";

const stockTool = betaZodTool({
  name: "check_stock",
  inputSchema: z.object({ item: z.string() }),
  description: "Report how many units of an item are in stock",
  run: (input) => `There are 12 units of ${input.item}`
});

const finalMessage = await client.beta.messages.toolRunner({
  model: "claude-opus-5-6",
  max_tokens: 1000,
  messages: [{ role: "user", content: "How many lamps are in stock?" }],
  tools: [stockTool]
});
console.log(finalMessage.content);
```

To recall the three: plain requests resolve directly, the streaming helper needs `finalMessage()`, and the tool runner resolves to the final message when awaited.